**Q: Our team would like to send a preliminary answer on a review case through Claude's beta Compliance API, then reopen it and revise once we've finished looking. We figured that's possible. Is it?**

That plan won't work. Respond to Review Case is the endpoint for sending your conclusion on a review case:

```
POST /v1/compliance/review/cases/{case_id}/respond
```

A response closes the case, and a closed case can't be reopened. Your preliminary answer would therefore close the case permanently, so hold the response until you have reached your conclusion. While you are still looking, you can read the case with Get Review Case, `GET /v1/compliance/review/cases/{case_id}`.